A founder watches her purchased Claude credit shrink while a promotional balance sits untouched. A few days later the purchased credit runs out, and the analytics app that charges its Claude usage to her account starts failing even though promotional credit remains.

The app is connected through linked billing, the beta feature that bills a Claude Console organization for Claude usage in a third-party app. Some promotional credits can't pay for linked usage, which is why the purchased balance may go down while a promotional balance stays the same. If nothing on the account can pay, the app's requests may be refused.

The fix is to add funds, since purchased credit can pay for linked usage. The purchase can take some time to apply, so the app may not recover right away. Anthropic may update what can pay as its credit programs change.